An engineer new to writing instructions for Claude asks how to make an action conditional on a check, and wants a worked example to read.

Anthropic's "The Complete Guide to Building Skills for Claude" has one: a sample payment-processing skill that illustrates domain-specific intelligence, the pattern for adding specialized knowledge beyond tool access. Before processing, it fetches transaction details via MCP (a connection to a service's tools), checks sanctions lists, verifies jurisdiction allowances, assesses risk level and documents the compliance decision. Then it branches:

```
IF compliance passed:
  - Call payment processing MCP tool
  - Apply appropriate fraud checks
  - Process transaction
ELSE:
  - Flag for review
  - Create compliance case
```

Payment happens only on a pass. The sample ends with an audit trail that logs all compliance checks, records processing decisions and generates an audit report.